**`org:admin` access tokens are short-lived**

The `org:admin` access token, which SDKs and the `ant` CLI take from `ANTHROPIC_AUTH_TOKEN`, does not last long. It authenticates Claude Admin API requests for customer-owned storage, the Enterprise Frontier Safeguards (EFS, beta) feature that keeps Sealed Safety Data in your own bucket. Because of its short life, the response to a 401 error on any of these requests is to get a new token and use that one instead.